Imani maintains the MCP server for an events company and wants coworkers to be able to attach the workshop agenda to their messages to Claude. She uses version 2 of the MCP Python SDK, where this kind of attachable data is called a resource.

The recipe has two parts: a function that returns the data, and `@mcp.resource()` with the resource's address on the line directly above that function.

```python
@mcp.resource("agenda://spring-workshop", mime_type="text/markdown")
async def spring_workshop_agenda() -> str:
    """Start and end time of each talk at the spring workshop."""
    response = await api.get("/events/spring-workshop/agenda")
    response.raise_for_status()
    return response.text
```

Before shipping it, she checks who can connect. This function does not check who is asking, so she should add the resource only if everyone able to connect to the MCP server is allowed to see the agenda.